One Anthropic Directory listing for a Claude connector (an MCP server listed after Anthropic's review) can still serve enterprise and multi-tenant customers who need elevated permissions or their own server URL. Two patterns cover this. In the first, the developer keeps the listing and gives enterprise customers a separate URL to add as a custom connector. In the second, the listing carries a URL pattern and each user enters their own URL when connecting; that kind of listing must have the **Verified** label before it can be published.